Claude in Chrome can't sign in to a tool on the user's behalf. When a site or dashboard requires authentication, the user logs in once in their own browser. Claude then works inside that already authenticated session, reading and acting on the pages. The limit matters for tasks involving internal dashboards, a CRM behind single sign-on, or any other web app behind a login.